A hobbyist game developer, Lucien, has written a level generator that sometimes gets stuck in an endless loop. He wants to run it on a remote machine with Claude's help, see what is running, and be able to stop a run that never finishes.

Sprites, a plugin in the Claude marketplace, has a group of tools whose names fit these needs. The listing describes a Sprite as a hardware-isolated execution environment for arbitrary code, in the form of a persistent Linux computer. The plugin's MCP server provides three execution tools:

```
exec
exec_kill
exec_list
```

Read by name, `exec` corresponds to running the generator, `exec_list` to seeing executions, and `exec_kill` to ending one. These are the three tools in the listing whose names begin with `exec`.